A trial registration assistant is entering a finished protocol into the public registry. The registry's field names do not match the headings in the document he was handed, and he is unsure what goes where.

The protocol was built from the FDA clinical protocol template in the clinical-trial-protocol skill, found in Anthropic's anthropics/healthcare repository, and Section 3 Objectives and Endpoints of that template supplies the mapping. For purposes of registration and reporting to ClinicalTrials.gov, the template's term Objectives aligns with Primary Purpose, and its term Endpoints aligns with Outcome Measures.

In the template, an objective is the purpose of the study in terms of the scientific question, and an endpoint is a specific measurement or observation of the intervention's effect. He draws on the objectives for Primary Purpose and on the endpoints for Outcome Measures.